**Does US-only inference only affect chat? Our developers mostly use Claude Code, so I assumed they'd be left out.**

They're included. On a usage-based Claude Enterprise plan, turning on US-only inference covers your organization's usage across all the Claude apps, and Claude Code and Claude Desktop are among them. Inference here means the model processing behind Claude's responses, and the setting keeps it on servers in the United States.

The coverage also reaches beyond the replies that people read. Background processing, such as conversation titles and memory, stays in the US as well. While the setting is on, usage on Claude Opus 4.6, Claude Sonnet 4.6, and later models is billed at 1.1x standard API rates.